**A tool that needs its own Linux namespace**

On his Windows laptop, Diego runs an agent under WSL2 with its shell commands confined. One tool in his build chain needs to create its own user namespace, a Linux isolation mechanism, and he wants confined commands to be allowed to do that.

In the TypeScript Agent SDK, the matching field is `allowNestedUserNamespaces` in `SandboxSettings`, the `sandbox` option of `query()`. It lets sandboxed commands on Linux and WSL2 create user namespaces. It defaults to `false` and requires Claude Code v2.1.305 or later, which means an SDK release with the same patch number or later:

```typescript
options: {
  sandbox: { enabled: true, allowNestedUserNamespaces: true }
}
```

Turning it on loosens Bash sandboxing. Before setting it to `true`, Diego should read the Claude Code documentation for `sandbox.allowNestedUserNamespaces`, which covers the tools that need it and how the loosening works.